**Unknown keys in the gateway's `desktop` policy**

The `desktop` policy of the Claude apps gateway carries Claude Desktop settings, and the gateway ships with a bundled Claude Desktop schema. Claude Code 2.1.295 (October 8, 2026) changed how the gateway treats a `desktop` policy key that this schema doesn't know: the gateway starts with a warning and serves the key. New Claude Desktop settings therefore need no gateway upgrade.